**A coding agent that stops mid-turn**

A Go developer built an agent on Claude Opus 5.6 that migrates legacy database code. Long turns keep getting cut off, even though the visible text is short and seems well under the output limit he chose.

The limit is `max_tokens`, and thinking counts toward it even when that thinking isn't returned. A lower value can therefore end a long turn early while little text has appeared.

For agentic coding with Claude Opus 5.6, set the limit to 128,000 and stream the response. In the Claude API request, the limit is:

```json
"max_tokens": 128000
```

In his Go SDK the field is `MaxTokens`, the same spelling that C# uses. The Java and PHP SDKs call it `maxTokens`.